Connect tokens on a Claude Enterprise MCP tunnel have a maximum of 20, and setup tokens have their own maximum of 20. A connect token lets a tunnel client connect, and a setup token lets the setup component manage the tunnel's certificate authorities. Revocation is what removes a token from the count. A token that has expired but isn't revoked continues to count toward the maximum.